**What's worth printing right after `client.beta.sessions.create` resolves, so I can debug a Claude Managed Agents run later?**

The returned object gives you `session.id` and `session.status`, and the ID is what you need to build the address of the session's trace:

```typescript
console.log(session.id, session.status);
console.log(`Trace: https://platform.claude.com/workspaces/default/agents/sessions/${session.id}`);
```

Check the `default` segment of that URL before you copy it into your TypeScript code. It is correct only when the API key belongs to the Default workspace. For a key from any other workspace, put that workspace's ID in place of `default`. The rest of the path, `/agents/sessions/` followed by the session ID, stays as written.